The developer of a board-game rules assistant has scheduled a nightly job that uploads every rulebook PDF again. The worry is that stored copies might vanish after a while and leave the assistant with dead references.

That job is unnecessary. Files uploaded to the Files API on Claude Platform persist until one of two things happens: they are deleted, or they reach their optional expiry. An expiry is set at upload through the `expires_in_seconds` parameter. A rulebook uploaded without it stays available, and Messages API requests can keep referencing its `file_id`.

The same rule means that extra copies from the nightly job remain stored until removed, against a total of 1 TB per organization. The developer can drop the job, keep one ID per rulebook, and clear out the duplicates with the TypeScript SDK:

```typescript
await client.files.delete("file_011CNha8iCJcU1wXNR6q4V8w");
```